Nothing in a Compliance API Activity Feed activity reveals whether a person typed an answer while attesting to a control on the claude.ai Security posture page, and the current-results endpoint omits that text as well. The answer responds to a question that the page can pose, sometimes as a requirement, when the person records a statement about the control. Limited to 2,000 characters, it is stored with the attestation as its comment.